Three changes reached people who talk to Claude out loud on July 23, 2026: a choice among Claude Opus, Claude Sonnet and Claude Haiku, access to connected tools like Slack and Gmail during a spoken conversation, and support for many more languages. Anthropic announced all three together, in a post titled "Think through hard problems in voice mode," as an update to voice mode in the Claude apps.